**Can I replace the encrypted advice with a short summary when saving history?**

*My storage layer normalizes messages, and that `encrypted_content` string looks like dead weight.*

Leave it exactly as received. With Claude's advisor tool (beta, Messages API), later requests should include the full assistant content, with `advisor_tool_result` blocks passed back verbatim. When the advisor is `claude-opus-5-6`, the newest Opus model, the block's `content` is the encrypted `advisor_redacted_result` variant. On the next request the server decrypts it and renders the advice into the prompt of the executor, the model doing the task. The mechanics are identical for every advisor model, so plaintext `advisor_result` blocks from an advisor such as `claude-opus-4-8` go back unchanged too.